What fallback credit does is reduce the cost of retrying a refused request on a different model. This Claude Platform beta (header `fallback-credit-2026-07-01`) bills the retry at cache read prices, which differ by model, provided that the retry sends the token from the refusal. The application avoids paying to cache the conversation twice. Most retries redeem the token on the first try, so simpler follow-up retries are needed only when the API rejects the retry with a 400 error.